**We eyeballed old versus new outputs and want to ship our Claude API speedup. Can the "quality not checked" note come off the commit message?**

No. Comparing old and new outputs side by side on a sample of real inputs is a cheap check when you can't build an eval yet, but it doesn't replace one. Shipping is your decision, and `/claude-api latency-optimize` makes the diff if you ask. The label stays on the diff, the report and any commit message. To lower the risk meanwhile, work through the options in the order it lists them: those least likely to change the answers come first, and those that most need a quality check are marked. None is safe unchecked. `/claude-api build-eval` builds the eval when you're ready.